On her laptop, a training coordinator at a consulting firm has a folder of Plugins she assembled for new hires. It isn't in a public repository anywhere. She asks a colleague whether the folder can be tested against claude.ai without being added to the organization yet.

It can, through Validate Plugin Marketplace Archive, a beta organization endpoint in the Claude API. Her folder is a plugin marketplace directory, meaning the directory of a marketplace that Plugins live in. The colleague compresses that directory into a `.zip` file and uploads it to:

```
POST /v1/organizations/plugin_marketplaces/validate_archive
```

The endpoint checks whether the uploaded marketplace would synchronize into claude.ai. Nothing is connected and nothing is stored as part of the check, which is the trial she asked for. Because the input is an uploaded `.zip`, she can run it on the local folder.